**Pull request: switch the C# summarizer to Claude Models on Google Cloud (Anthropic managed)**

**Summary.** The summarizer currently uses Claude Models on Google Cloud (Google managed). This change sends it to Claude Models on Google Cloud (Anthropic managed), following the published steps for moving to that offering. Going back remains possible, because the opposite direction has its own steps.

**SDK change.** We keep the Anthropic C# SDK and change which client we construct.

```
removed: AnthropicVertexClient
added:   AnthropicGoogleCloudClient
```

The PHP admin tool and the Ruby worker will follow in later pull requests. PHP replaces `Anthropic\Vertex\Client` with `Anthropic\GoogleCloud\Client`, and Ruby replaces `Anthropic::VertexClient` with `Anthropic::GoogleCloudClient`.

**Test fixtures.** Our recorded requests were rewritten to match the Claude API format, which the Anthropic managed offering shares. Reviewers should confirm four things in them:

- The URL contains our workspace ID and finishes with a Claude API path of the `/v1/{endpoint}` kind, here `.../invoke/v1/messages`.
- `model` is a field of the request body.
- The version is sent as the `anthropic-version` header.
- Streaming fixtures set `"stream": true` in the body.

**Before deploying.** An administrator must grant access through this offering's IAM roles, which are `roles/claude.admin`, `roles/claude.user` and `roles/claude.viewer`. Management now happens in the Claude Console (`platform.claude.com`). To reach it, begin in the Google Cloud console, where the offering carries the label "Anthropic managed".

**Out of scope.** The nightly batch script calls `api.anthropic.com` with an API key from our existing Anthropic organization. Calls like that can be moved to the Anthropic managed offering as well, under the steps for moving from an existing Anthropic organization, and we will handle them separately.